Ocean Depths is one of the themes in the theme-factory skill, which Anthropic publishes in its anthropics/skills repository on GitHub. A skill is a folder of instructions, scripts and resources that Claude loads dynamically to improve performance on specialized tasks. The theme's definition lives at `skills/theme-factory/themes/ocean-depths.md`, which describes it as "A professional and calming maritime theme that evokes the serenity of deep ocean waters." The same file sets out the theme's color palette, its typography and the uses it suits best.